**Q: I supervise a law school clinic and noticed a `/deadlines` command in Anthropic's legal-clinic plugin. What is it for?**

A: It tracks case deadlines. The `deadlines` skill belongs to the legal-clinic plugin in Anthropic's claude-for-legal GitHub repository, and you invoke it as `/deadlines` or by its full name, `/legal-clinic:deadlines`. The skill describes itself as the clinic's central operational record, the place where deadlines across all cases are kept. Students and supervisors both use it. It is meant for four situations: adding a deadline, asking what's due this week, getting a deadline report, and updating a case deadline. It can also mark a deadline complete or close one without completing it.